On her first day with a new legal plugin, a paralegal named Ife tries to start a list of her company's AI tools and is sent to an interview instead. This is intended. The ai-inventory skill in the ai-governance-legal plugin, from Anthropic's claude-for-legal repository, tells Claude to read the plugin's config before doing anything else:

```
~/.claude/plugins/config/claude-for-legal/ai-governance-legal/CLAUDE.md
```

If that file is missing, or if it still contains `[PLACEHOLDER]` markers, Claude is to direct the user to run this command first:

```
/ai-governance-legal:cold-start-interview
```

The cold-start interview is how the plugin learns about the team: whether it is a builder, a deployer or both, which regulations apply, and what its use case red lines are. Once the config exists and its placeholders are gone, Ife can return to the inventory.